Two accountants installed the same Claude Code mod to restyle messages in the Desktop app's Code tab. Lena sees the full look. Farid, who reads with the OpenDyslexic font, gets the bubbles but not the serif typeface, and he assumes his install is broken.

His install is fine. A mod is a plugin that can style messages by passing `style` to `$.theme.set` (Claude Code v2.1.329 or later in the Code tab), and accessibility settings override that style in two ways:

- With an accessibility font such as OpenDyslexic, messages keep that font.
- With higher contrast turned on, either in the app or in the operating system, messages show without the style.

So a missing font points to the font setting, while a completely unstyled conversation can point to a higher contrast setting. If Farid wants to see the whole style, he turns these settings off.